**The mechanism that opens pre-standard functionality**

Functionality that the standard Claude API does not include yet, whether an experimental feature or a new model capability, can still be reached by developers who ask for it in their requests. Calling a private Model Context Protocol (MCP) server from the Messages API over MCP tunnels (research preview on Claude Platform) is a case in point: the request sends a value such as `mcp-client-2025-11-20`, or alternatively `mcp-client-2026-09-15` or `mcp-client-2026-11-21`. Values of this kind are called beta headers.